Marguerite supports the laptops at a publishing house. She wants editors to work with Claude Desktop in a short, known list of folders, and she is unsure which folders belong on that list so that projects are saved in the usual place.

The Restricted and Locked down security profiles for Claude Desktop on third-party (3P) answer this the same way. A security profile is an example set of configuration keys that an administrator adapts, and both of these profiles set `allowedWorkspaceFolders` to this value:

```json
[{"path":"~/Documents/Claude"},{"path":"~/Claude/Projects"}]
```

The second entry matters because `~/Claude/Projects` is where Claude Desktop keeps project files by default. Marguerite can take the two-folder list as her starting value and adjust it for her environment, keeping `~/Claude/Projects` in place so that the default project folder remains allowed.